**Escalating a server-side fallback problem**

Sometimes a Claude API request doesn't fall back as expected, or an unexpected model answers, and your own debugging doesn't explain it. The next step is to ask support for help. For problems with this beta feature, server-side fallback (`server-side-fallback-2026-07-01`, which retries refusals on another model), include two things in the report: copy `stop_details` from the response, and provide the request ID.